An engineer at a ticketing startup wanted Claude to submit data to an internal service from Slack. He edited the access rule and sent just `["POST"]` as the methods. Afterward, Claude's plain reads from that host were refused.

The cause is how updates work in the Claude Tag API, which is in beta and available to Claude Enterprise organizations only. The rule is a domain entry, which allows or blocks Claude's requests to named hosts. In an update, every list sent overwrites the stored list, and nothing is appended. An allow entry starts with `GET`, `HEAD`, and `OPTIONS`, so sending `POST` alone dropped all three. The fix is to put the complete list in `match.methods`, written this way in the Python SDK's `update` call:

```python
match={"methods": ["GET", "HEAD", "OPTIONS", "POST"]}
```

The hosts don't need resending, since omitted fields keep their values.